**If my Inference hooks server sends back a deny a little late, does it still count? And where do I change the deadline?**

A late verdict is treated as an unreachable server, so your failure handling **Mode** decides the outcome. In Claude Enterprise's Inference hooks, the deadline is **Prompt verdict timeout (ms)**: 1 to 10,000ms, default 5,000ms, measured across the entire exchange with your AI security server. Pick the lowest value that the server can reliably meet.

Look for the field under the **Check prompts and tool calls** switch, or under **Failure handling** if your page doesn't show that switch. It remains editable while the switch is off, because **Test connection** and the circuit breaker's recovery checks use the same timeout. Click **Save changes** to keep a new value.